**Where global or regional routing is chosen for Claude on Bedrock**

A developer who calls Claude through Amazon Bedrock (`bedrock-runtime`) and wants to move between worldwide dynamic routing and US routing edits a single value: the model ID. In this Python example, only the first segment of the string differs between the two options.

```python
from anthropic import AnthropicBedrock

client = AnthropicBedrock(aws_region="us-west-2")

message = client.messages.create(
    model="us.anthropic.claude-opus-4-6-v1",  # or "global.anthropic.claude-opus-4-6-v1"
    max_tokens=256,
    messages=[{"role": "user", "content": "Hello, world"}],
)
```

US regional routing, known as CRIS, comes from the `us.` prefix. Global cross-region inference comes from the `global.` prefix.